Kofi, a Slack Org Admin at a hotel group on Enterprise Grid, asked Claude in Slack for a code to link Slack with the company's Claude organization. The reply held two codes, and he doesn't know which to use.

This is how Claude Tag pairs a Grid. When a Slack Org Owner or Org Admin sends the following, with no other text, in a channel of any workspace in the Grid, Claude returns two pairing codes:

```
@Claude connect
```

The code beginning `enterprise_` pairs every workspace in the Grid that isn't already paired on its own. The code beginning `workspace_` pairs only the workspace where the command was sent. Since Kofi wants all of the group's workspaces covered, the `enterprise_` code is the one for a Claude organization Owner to paste.